**Granting fewer permissions to Claude on GitHub**

You can't pick individual permissions while installing the official Claude GitHub App, because GitHub makes you take the whole set. If your organization wants to grant nothing beyond what the Claude Code GitHub Action relies on, meaning Contents, Issues, and Pull requests, the route is to build your own app with just those three. Check which features you need first. Code Review and web auto-fix won't work through it, since both depend on the official app. A custom GitHub App is therefore a fit when the Action is the Claude feature you plan to run.